Owen, an engineering manager, asks Claude Cowork for a plan each morning and a recap each evening. The recap never mentions what the plan promised, and on Mondays he has nothing to show him how last week went.

A working folder fixes both problems. In the "Daily bookends" workflow for Claude Cowork, Owen creates a folder named Daily and points Claude at it. Each morning briefing and evening wrap is written there under the date, in the form YYYY-MM-DD.md:

```
Daily
  2026-04-28.md
  2026-04-27.md
  priorities.md
```

Because both runs write to the folder, the evening run reads what the morning run set out to do. Monday's briefing can also look back over the previous week's files.